`end_turn` as a `stop_reason` does not guarantee that a Claude API message is free of tool calls. After a model fallback, the message can still hold the `tool_use` block of the model that refused. A streaming loop over the beta tool runner in the Claude TypeScript SDK should break on that combination and leave the call unexecuted.

```typescript
const message = await messageStream.finalMessage();
const hasToolUse = message.content.some((b) => b.type === "tool_use");
if (hasToolUse && message.stop_reason === "end_turn") break;
```